While wiring a bird-call identification service on Compute Engine to the Claude API, a developer decodes the token that Google hands the instance and finds a long run of digits as its subject. She expected something containing her project name that she could match as a pattern.

Those digits are the `sub` claim. In Workload Identity Federation (WIF), where a workload exchanges a Google-signed identity token for a short-lived Claude API access token, `sub` holds the Google service account's opaque numeric unique ID. It has no stable prefix, so no leading portion is safe to match on. The federation rule, which decides which tokens Anthropic accepts, therefore needs the whole number in `claims.sub`, never a `subject_prefix`. She can look the number up directly:

```bash
gcloud iam service-accounts describe inference-worker@my-project.iam.gserviceaccount.com --format='value(uniqueId)'
```

The readable address lives in the separate `email` claim, which the token carries when requested with `format=full`.